Developers who want Claude's help building an extension for MySQL from start to finish, carrying a PostgreSQL extension over to MySQL, or installing VillageSQL Server can find a plugin for those tasks in the Claude marketplace. VillageSQL is MySQL with extensions, and the plugin that supplies skills for it is named VillageSQL Skills. Its marketplace page uses the slug `vsql-extension-builder`.